**Q: My Python Agent SDK script works on my laptop, but on a new machine it dies with "Claude Code not found". What is this error, and how do I catch it to show something friendlier?**

That text is the default message of `CLINotFoundError`, which the Python Agent SDK raises when the Claude Code CLI is not installed or can't be found. Its constructor takes `message`, defaulting to `"Claude Code not found"`, and an optional `cli_path`, the path to the CLI that was not found.

The class subclasses `CLIConnectionError`, so place it first if you handle both:

```python
try:
    async for message in query(prompt="Create a Python web server"):
        print(message)
except CLINotFoundError:
    print("The Claude Code CLI is missing.")
except CLIConnectionError:
    print("Could not connect to Claude Code.")
```